**Fixing "Workflow validation failed" with Claude Code in GitHub Actions**

*Q: I keep hitting "Workflow validation failed" when Claude Code runs in GitHub Actions, and honestly I'm not sure what to try or who to tell. What are the steps?*

Work through them in this order:

1. Check that your workflow syntax is correct.
2. Check that all required parameters are passed.
3. If the error persists, file an issue at github.com/anthropics/claude-code-action and include your workflow configuration.

This error typically shows up with reusable workflows, so if your Claude Code setup in GitHub Actions involves one, give it particular attention during the first two checks. The repository in step 3 is the place to report the problem once both checks pass and the error is still there.